**Q: What problems are AI agents supposed to solve for a startup?**

Three resource constraints, according to Anthropic's November 3, 2025 article "Building AI agents for startups," which says every startup faces them. The first is time: agents reclaim hours spent on repetitive work that would otherwise pull founders and early hires away from strategy, fundraising or the product. The second is expertise: agents supply specialized skills when nobody in-house has them. The third is the tension between quality and pace: agents maintain quality while the company operates at startup speed. The article backs these claims with customer examples, among them Campfire for busywork, eSentire for expertise and StackBlitz for speed with quality.